A self-hosted sandbox in Claude Managed Agents comes with no default restriction on egress, the outbound network traffic from the container, so limiting it is the operator's job. The `web_search` and `web_fetch` tools are a separate case because they run on Anthropic's servers. They are governed by the agent toolset settings `enabled`, `allowed_domains` and `blocked_domains`, and by the organization's web settings on the Console's Capabilities page.